A computer use integration that worked on Claude Fable 5.1 may fail right after the upgrade to Claude Fable 5.2 with a 400 `invalid_request_error`. The failure shows up on all platforms but one, since Amazon Bedrock continues to accept the older tool. Look at the tool that the request declares: the cause is `computer_20251124`. The fix is migrating to the `computer_toolset_20260801` toolset, which Claude Fable 5.1 also accepts and through which Claude Fable 5.2 supports computer use.